**Q: My understanding is that once we add our key to Claude Enterprise, revoking it locks everything we've ever stored, old chats included. Is that how it works?**

No. On Claude Enterprise, a customer-managed encryption key (CMEK) takes effect up to a day after you add it, and data written before it takes effect remains encrypted with Anthropic's key.

Search indexes follow a similar rule. Content indexed before your key takes effect stays under Anthropic's key until that content is updated or deleted, and revoking your key doesn't lock it. Chats and project files that are added or updated after the key takes effect are indexed under your key.